**Incident review: a log-triage agent that stalled, then failed**

*System.* A Python service gives `claude-opus-5-6` the Claude bash tool (`bash_20250124`). Claude names a shell command in a `tool_use` block, the service runs it in its own bash process, and the output goes back in a `tool_result` block.

*First symptom.* A requested command opened a log file in `less`. The pager sat waiting for input on stdin, which a bash tool session cannot supply. The same limit rules out `vim` and password prompts.

*Why the stall went uncorrected.* The tool has no streaming. Claude learns nothing about a running command until the application sends the `tool_result` in its next request, and the service never sent one.

*Second symptom.* An engineer restarted the shell by hand, and the working directory and environment variables were gone. Session state is held on the client side, so carrying the shell from turn to turn is the application's job.

*Third symptom.* The retry printed the entire log, and the Claude API rejected the request as oversized. The API never trims a tool result to make it fit.

*Changes made.* Every command now has a deadline, and a timeout is reported as a `tool_result` with `is_error` set to `true`. Output passes through this function first:

```python
def truncate_output(output, max_lines=100):
    lines = output.split("\n")
    if len(lines) > max_lines:
        truncated = "\n".join(lines[:max_lines])
        return f"{truncated}\n\n... Output truncated ({len(lines)} total lines) ..."
    return output
```

Truncation also lowered token use. Whatever stdout, stderr, error text or file content the service returns consumes tokens beyond the tool definition.